**Q: I keep hitting access errors when pushing contacts from Common Room through Claude. I figure all of them need an admin to sort out. True?**

Two of the three permission-related failures need an admin, and one doesn't. The contact-actions skill in the Common Room plugin pairs each with a fix. For "Action category not allowed", a workspace admin allows the category, which is done under Settings > OAuth clients > Allowed actions. For "Permission denied", the seller needs export permission from an admin. For "Sender not allowed", the fix is to pick another sender that the seller may use.